Bea administers Linux servers and runs Claude Code on a remote machine over SSH. When Claude produces a long script, getting it out through the clipboard is awkward, so she drags her mouse over the terminal text and pastes it into an editor, picking up stray line breaks along the way.

The `/copy` command offers a route that avoids the clipboard. Claude Code 2.1.72, released on March 10, 2026, added a `w` key to it that writes the focused selection directly to a file, which is useful over SSH. Bea runs the command:

```
/copy
```

She moves the focus to the selection she wants and presses `w`. The text goes to a file without passing through the clipboard at all.